An operations manager needs an internal tracking tool changed to match how her team works now. The engineering queue is long, and her request is small enough that it keeps slipping down the list.

Anthropic's case study of Lazy AI addresses this kind of bottleneck. Lazy AI uses Claude so that users can build web apps through conversational prompts, and according to the case study it lets business teams modify and tailor systems to their needs without relying heavily on engineering resources. Peter Szalontay, Co-Founder & CEO at Lazy AI, described his own version of the problem: “As a product manager, I didn’t have time to relearn how to code. Now I’m able to independently prototype my software projects without bugging our engineers.” The claim is reduced reliance on engineers, and Szalontay's example is prototyping, meaning building early working versions on his own.